A solutions architect has a list of capabilities to add to an agent and keeps reaching for a whole extra agent each time. She wants a way to compare lighter options. The decision framework in Anthropic's StockPilot workshop (Code with Claude 2026) lines up three choices on one scale, from "cheaper, weaker" to "more power, more cost". At the cheap end is the tool call: one function, stateless and deterministic. In the middle is the skill, a set of instructions that the agent reads on demand. At the costly end is the subagent, a separate agent with its own context window and its own goal. For each item on her list, she can ask which description fits: a single function, guidance consulted when needed, or work with its own goal and context.